PocketSmith, the company whose PocketSmith Complete Access connector appears in the Claude marketplace, describes itself there as "a leading personal finance software, trusted by over 380,000 users in 190 countries." It says that it helps "Household CFOs" around the world take control of their money and achieve their financial goals. The features it names are forecasting, multi-currency support and flexible budgeting tools, which it presents as a highly customizable approach to money management.